Estimating the workload for an upcoming coverage launch, a research manager needed a number for how many graphics the team would have to make, and whether they could be collected in an appendix. The initiating-coverage report template in Anthropic's `anthropics/financial-services` repository sets the target at 20-30+ charts throughout the report. They are embedded within the text and are not grouped separately, which rules out a chart appendix. Three subjects get specific emphasis: revenue by product or segment as a stacked area chart, revenue by geography as a stacked bar chart, and financial performance trends across multiple charts. The manager scheduled at least twenty charts, assigned each to the section where it would be discussed, and gave the financial ones to the most experienced analyst.